# A conversation about tidying up old agents

Two engineers were clearing unused resources from a Claude Managed Agents (beta) project that included scheduled deployments, which start agent sessions on a cron schedule.

**Priya:** I'm about to archive the triage agent. A deployment still points at it. Will that just fail tonight?

**Tomás:** It won't reach tonight. Archiving an agent archives its deployment in the same operation. And archiving a deployment is terminal: the schedule is over and you can't modify the deployment afterward. It's the same end state as this Python call:

```python
client.beta.deployments.archive(deployment.id)
```

**Priya:** What if I delete the agent instead?

**Tomás:** Same destination, later. The next scheduled trigger notices that the agent is gone and archives the deployment then. In neither case do you get a deployment run, the record normally written for a trigger attempt.

**Priya:** So a dashboard built on failed runs would show nothing. How would we notice?

**Tomás:** Through webhooks. Every lifecycle change, whether paused, unpaused or archived, emits one of the Deployment events, so we can react without polling.

**Priya:** The old environment and vault are on my list too, plus a subagent that another agent references.

**Tomás:** Those end differently. An archived environment or vault is an unrecoverable session-creation error, so the trigger records a failed run and pauses the deployment. An archived subagent does the same, with `error.type: "agent_archived_error"`. Afterward the deployment's `paused_reason.error.type` carries the same value as the failed run's `error.type`.

**Priya:** Then those deployments end up paused, and the triage one ends up archived for good. I'll check who uses it first.